**Choosing a log level in stateless MCP**

A Model Context Protocol client that wants a certain log level from a server states it on the request itself. Under the stateless design of SEP-2575 (created 2025-06-18), the setting goes into the request's `_meta` object under the key `io.modelcontextprotocol/logLevel`. No separate method call exists for setting the level, because the method that used to do so, `logging/setLevel`, was dropped without a successor RPC. The SEP captures the design at finalization, so later changes to logging behavior would appear in the current specification and its changelog.